During a code review, Olu notices that a teammate's chat client takes whatever picture address a connected server announces, downloads it and displays it with no checks. The teammate argues that a tiny decorative image is harmless.

The Model Context Protocol (MCP) specification, version 2026-07-28, says otherwise. Servers expose visual identifiers through the `icons` property, and consumers of that icon metadata MUST take appropriate security precautions to prevent compromise. Both the metadata and the icon bytes are to be treated as untrusted inputs, with defenses against network, privacy and parsing risks.

Olu's review comments list the concrete steps: accept only HTTPS or `data:` URIs, verify that the URI has the same origin as the server, fetch without credentials, withstand oversized images, be cautious about executable content such as JavaScript in SVG, and validate MIME types and file contents before rendering.